**What should my alerting switch on when a workflow run ends badly? A short mapping would help.**

Switch on `result.error.type` of the ended run. For dynamic workflow runs in Claude Managed Agents (beta), these values name the cause:

| `result.error.type` | Cause |
|---|---|
| `thread_limit_error` | The run went over the server's lifetime thread limit. |
| `timeout_error` | The run outlived its lifetime (24 hours by default). |
| `unknown_error` | After the start, the run went over one of the server's other workflow limits. |
| `program_error` | The workflow broke a workflow rule that is not a limit. |

Both `unknown_error` and `program_error` come after a `workflow_run.error` event, so deduplicate if you alert on that event too. A workflow refused at the start never becomes a run and produces only the `workflow_run.error`.